**Briefing: Questions About Access and Folders in the Kiteworks MCP Server**

This briefing covers the Kiteworks MCP Server, a plugin in the Claude marketplace that links AI assistants to a Kiteworks instance using the Model Context Protocol (MCP). The answers follow the key features given on its marketplace listing.

**Which security standard does the server use?**
It uses OAuth 2.1. The listing names the feature "OAuth 2.1 Security" and specifies the "Authorization Code flow with PKCE".

**What can an assistant learn about the user?**
Through the feature called User Information, an assistant can access two things: details about the current user, and authentication status. The feature is described in terms of the current user.

**Can an assistant change the folder structure, or only look at it?**
It can do both. Folder Operations include navigating hierarchies, which lets the assistant move through the existing structure. The other four folder actions alter that structure: creating a folder, renaming one, moving one, and deleting one. A user who wants to reorganize a project area could, for example, ask for a new folder to be created, an existing one to be moved, and an unneeded one to be deleted, and each request matches a listed action.

**Where is the documentation?**
The Documentation link on the marketplace listing points to https://developer.kiteworks.com/mcp-landing-page.htm, a page on the developer.kiteworks.com domain.